# Worked Example: Overriding Zoom Bot Defaults for Testing

A developer is testing a bot built from the Meeting SDK Bot (Linux) guide in the partner-built Zoom plugin for Claude and wants failures to surface quickly. The guide's defaults live in this C++ struct (comments shortened):

```cpp
struct BotConfig {
    int join_retry_attempts = 5;
    int join_retry_interval_ms = 60000;   // Constant interval: 60s
    int reconnect_max_attempts = 3;
    int reconnect_base_delay_ms = 2000;   // Exponential backoff: 2s, 4s, 8s...
    int schedule_poll_interval_ms = 30000;
    int auth_timeout_ms = 10000;
    int join_timeout_ms = 30000;
};
```

Left alone, the bot tries to join five times at a steady 60-second interval, and after a mid-meeting network failure it reconnects up to three times, starting at two seconds and doubling.

The guide's `loadConfig()` function, its recommended method for production, reads environment variables and overrides a field only when the variable is present. One of its four checks looks like this:

```cpp
if ((env = getenv("BOT_JOIN_RETRY_ATTEMPTS"))) {
    cfg.join_retry_attempts = atoi(env);
}
```

The developer applies the guide's fail-fast example:

```bash
export BOT_JOIN_RETRY_ATTEMPTS=2
export BOT_JOIN_RETRY_INTERVAL_MS=10000   # 10s
export BOT_RECONNECT_MAX_ATTEMPTS=1
export BOT_RECONNECT_BASE_DELAY_MS=1000   # 1s
```

The bot now makes two join attempts at a 10-second interval and a single reconnection attempt with a one-second base delay.

The last three fields keep their defaults, since `loadConfig()` reads no variable for them. SDK authentication still times out at 10 seconds, one join attempt still times out at 30 seconds, and the schedule is still polled every 30 seconds if no webhook is available.